**Q: I've been coding for fifteen years, and I figured a terminal tool would be limited to whatever is on my disk. Can Claude Code look things up online, say the docs for a library I haven't used before?**

Yes. Web access is one of the capabilities that Claude Code comes with, so it isn't confined to local files. Claude Code can use the web to search documentation, fetch code examples and more.

For an unfamiliar library, you could ask Claude Code to search for the documentation or fetch a usage example, then have it edit the files in your project with its file operation tools. Web access sits alongside file operations, terminal access and MCP server support in Claude Code's toolset.